An instructor preparing a lab wants Claude Code to talk students through a problem without using any tools. Listing every tool by name in the permission rules seems tedious, and she worries that a misspelled name would go unnoticed.

Claude Code 2.1.166 added glob patterns, meaning wildcard matches, in the tool-name position of deny rules, which are the rules that block tools. A deny rule of `"*"` denies all tools, which covers her lab in one entry.

The support is not symmetrical. Allow rules reject non-MCP globs, so she couldn't use the same wildcard to permit ordinary tools. The release also addressed her spelling worry: unknown tool names in deny rules produce a warning at startup, so a mistyped name is flagged when Claude Code launches.